New salons can't finish connecting their accounts to a booking-message writer. The founder opens the Claude Console, reads that the service account no longer exists, and is tempted to click **Delete app** and start over.

Deleting is unnecessary. The product uses Linked billing, in beta on the Claude API, and its operator service account, the account that bills linked customers, was archived. `auth.claude.com` refuses every code exchange, the last linking step that trades a one-time code for a connection, only until the app has a new operator. Nothing can bill as the app until then.

Recovery means unlinking each customer in the Console, selecting a new service account, and having customers link again. One case blocks this: if the app's default workspace is archived too, the Console can't select a new service account, and the founder must contact [Anthropic support](https://support.claude.com/en/articles/9015913-how-to-get-support).